**A feature removed in Claude Code 2.1.222**

Someone comparing older Claude Code instructions with version 2.1.222 will find one feature gone entirely. That release, dated August 4, 2026, changed Remote Control auto-start, improved auto mode safety and adjusted how diffs are produced, and it also took a feature out of the product. The feature it removed was ultraplan.